**I trade a mix of assets. I understood that the Twelve Data connector for Claude has prices for commodities and bonds as well as stocks, and that it includes historical data. Is that correct?**

Yes on both counts. The Twelve Data connector for Claude provides real-time and historical OHLCV prices, where OHLCV stands for open, high, low, close and volume. Six asset types are named in its marketplace listing: stocks, forex pairs, cryptocurrencies, ETFs, commodities and bonds. The coverage extends across 50+ global exchanges. Your plan matters here, because the listing also says that Twelve Data's paid plans unlock real-time data and global exchange coverage, while a free API key is available for getting started.